A freight quoting tool written in Java treats every error from its agent session alike: it logs a line and assumes the carrier lookups keep going. Sometimes they do, and sometimes they are gone.

Claude Managed Agents (beta) marks one class of errors precisely. An `exhausted` error is a `session.error` event whose retry status has the type `exhausted`. The field is `retry_status`, spelled `retryStatus` in Java and PHP and `RetryStatus` in C# and Go.

Checking that type is only the first step for a session with async tools, where scripts make the agent's calls. Many `exhausted` errors are stops, and most stops leave scripts open. Some are not stops at all, and the server ends the thread's scripts and closes their calls. One example is an `exhausted` error that occurs because the thread isn't allowed to run or to use its model.